An agent in Claude Managed Agents (beta) can lose its inference geo pin after an update that never mentioned geography. This happens when the update includes a model object lacking `inference_geo`, and it is also the way to clear a pin on purpose. To retain a pin, repeat it, as in `{"id": "claude-opus-5-6", "inference_geo": "us"}`. The cause is whole-object replacement of `model`, which drops omitted fields, with `effort` as the single exception if `id` is unchanged.